A drug-safety analyst counting bleeding events finds her totals inflated by orders like "Monitor for GI bleed." Her first instinct is to mark such lines as negative or uncertain, and she wonders whether that is right.

The example table of the clinical-note-extract skill in Anthropic's anthropics/healthcare repository codes them differently. The skill uses three axes: `presence`, `temporality` and `experiencer`. "Monitor for GI bleed.", "Rule out PE." and "for DVT prophylaxis" are all coded as presence `present`, temporality `hypothetical`, experiencer `patient`. Only temporality moves off its default, because monitored-for, rule-out and prophylaxis-for findings count as `hypothetical` on that axis. By contrast, "History of DVT in 2018." is `present`, `historical`, `patient`, a past finding. To drop the watch-for lines from her count, the analyst would filter on `temporality`, since `presence` reads `present` in both kinds.